**Our Code Review check failed to start because of a server hiccup. Do I need to kick it off again myself?**

Look at the check run before doing anything. The Claude Code 2.1.311 release (October 26, 2026) improved Code Review so that a review whose session fails to start because of a transient server fault is retried once automatically, and its check run says so. That retry happens a single time. The same release covered another outcome: when the model still can't analyze a change on the automatic retry, the check run says that no further automatic review will start. After that message, waiting won't produce another automatic review.